**`200` with a `content` field from a Claude Code gateway test**

A `200` response with a `content` field, returned to a minimal `POST /v1/messages` test request, means the LLM gateway for Claude Code reached the provider. It does not establish which model answered. A prefix rule or a catch-all rule in the gateway can route the requested name to a different model, so check the gateway's logs to confirm the model that handled the request.